**Catching regressions without maintaining fixed limits**

A fixed pass mark for latency or error rate goes stale: someone must pick the value, and someone must revisit it whenever the MCP server evolves. If what you really want to ask is whether today's build performs worse than an earlier one, keep the summary from an earlier MCP Inspector load run and measure each new run against it. The Inspector calls this comparing against a baseline, and the saved summary is passed in with the `--load-baseline` flag.